**Q: My company pays for Claude Team, so I figured Claude in Chrome would just work. I can't get it going, and a coworker found that certain sites are off limits. Who controls this?**

Your organization's admin does. On Team and Enterprise plans, the admin decides whether the Claude in Chrome extension is enabled for the organization. The admin can also limit which websites Claude may access, using allowlists and blocklists, which may be what your coworker ran into.

If you can't install or use the extension on one of these plans, contact your admin.